To ask plain-language questions about Sentry errors from Claude Code, such as which errors topped the last 24 hours or which unresolved issues are assigned to them, a developer with the Sentry plugin installed types a command and then the question itself. That command is `/seer`, as in this example:

```
/seer Show me unresolved issues assigned to me.
```